After having Claude check a batch of scanner alerts against his company's billing code, Arjun needs two things: something readable for the Monday meeting, and a machine-readable list with each alert's outcome recorded. He was about to merge the verdicts back into the original file with a script.

Vulnerability Triage in the Claude Security plugin for Claude Code already writes both. When a command such as `/claude-security triage results.sarif` finishes, the output is in a new `CLAUDE-SECURITY-<timestamp>/` directory:

* `FINDINGS-TRIAGE.md` is the report.
* `FINDINGS-TRIAGE.sarif`, beside it, is Arjun's own list with the verdicts added.

The directory is a new one, so he should look there and not in the folder of an earlier scan. Before the meeting he should read the report's **Not validated** part himself. It holds the rejected findings, and the triage is more likely to reject a real finding that the list describes in only a few words.